**`retrieve`, `update` and `delete` on `rbac_groups()`**

In the Anthropic Rust SDK, `client.organization().rbac_groups()` has three methods for a single RBAC (role-based access control) group, all addressed to `/v1/organizations/rbac_groups/{rbac_group_id}`. `retrieve(RbacGroupRetrieveParams)` uses `GET` and `update(RbacGroupUpdateParams)` uses `POST`, and each returns `RbacGroup` when awaited. `delete(RbacGroupDeleteParams)` uses `DELETE` and returns `DeletedRbacGroup`.

```rust
// params: RbacGroupUpdateParams
client.organization().rbac_groups().update(params).await;
```